A platform engineer at a logistics firm is about to let a coding agent touch the company's messaging account, and she has to decide which actions it may take alone. Michael Carpenter, Director of Product at Twilio, answered that question for the Feature Factory, the self-learning development system he built with Claude Code, by sorting operations into four risk tiers. Tier one is fully autonomous and covers read-only queries like logs and status checks. Tier two is controlled with guardrails, such as sending a rate-limited test SMS. Tier three needs human approval: deploying code, configuring webhooks, purchasing numbers. Tier four is never autonomous: deleting resources, force-pushing, skipping hooks. Carpenter set these boundaries before writing business logic, because deploying functions and buying phone numbers cost money, change production state and are hard to reverse. The engineer can list her agent's operations and place each one in a tier.